A user-defined tool puts three jobs on the developer who uses the Claude API: writing the schema, running the code and returning the results. It is client-executed, so the operation runs on the application's side. This kind of tool is also the most common case, since the vast majority of tool-use traffic is user-defined tools calling into application-specific logic.